**Path prefixes for a Claude Tag authorization server connection**

**Path prefixes** is the setting in the **Edit connection** dialog that limits an existing Claude Tag authorization server connection to certain paths. If you listed **Allowed API paths**, the paths Claude may use on a host shared with the token endpoint, when connecting the server, the prefixes can't allow anything outside them. In that case `*` isn't a wildcard in a prefix either, and matches only a literal `*`.